**Q: Does the order matter between enabling the Compliance API and creating the key that reads activity events?**

Yes. Enable the Compliance API first, then create the Console Admin API key. A key created before the Compliance API was enabled can't read the Activity Feed, the stream of organization-wide activity events, and the fix is to replace it with a new key. If you plan to reuse an existing key, check when it was made.

The type of credential matters too. In a Claude Console organization, only a Console Admin API key reads the Activity Feed. A token with the `org:admin` scope can't, even though it is the other credential that manages the whole organization.